**Claude Fable 5.1 and vulnerability finding in source code**

Claude Fable 5.1 may be asked to find vulnerabilities in source code; that task is permitted. The model runs safety classifiers, and these produce fewer false positives (mistaken blocks of harmless requests) than the classifiers of Claude Fable 5 did at launch. Fewer is not zero, however. A legitimate request can still be stopped, in which case the response returns `stop_reason: "refusal"`.